Nodes that run gVisor are one of the cluster requirements for self-hosted Claude Managed Agents, alongside the Agent Sandbox controller, NetworkPolicy enforcement, and a Kubernetes version of at least 1.30. The install steps carry over to clusters other than Google Kubernetes Engine (GKE), though the prerequisites and a few chart values change there. On GKE itself, each requirement maps to a named feature:

* gVisor nodes: a GKE Sandbox node pool
* The controller: the Agent Sandbox add-on
* NetworkPolicy enforcement: Dataplane V2 or Calico